**Assembling a batch submission from a shell with AWS credentials**

Five shell variables feed the command that submits a batch of Claude requests through AWS: `$AWS_REGION`, `$AWS_ACCESS_KEY_ID`, `$AWS_SECRET_ACCESS_KEY`, `$AWS_SESSION_TOKEN` and `$ANTHROPIC_AWS_WORKSPACE_ID`. The region is used twice, in the hostname and in the signing string. In the pattern below, `[...]` stands for the list of individual requests, each with a `custom_id` and `params`:

```bash
curl https://aws-external-anthropic.$AWS_REGION.api.aws/v1/messages/batches \
    -H 'Content-Type: application/json' \
    -H 'anthropic-version: 2026-10-21' \
    --aws-sigv4 "aws:amz:$AWS_REGION:aws-external-anthropic" \
    --user "$AWS_ACCESS_KEY_ID:$AWS_SECRET_ACCESS_KEY" \
    -H "x-amz-security-token: $AWS_SESSION_TOKEN" \
    -H "anthropic-workspace-id: $ANTHROPIC_AWS_WORKSPACE_ID" \
    -d '{"requests": [...]}'
```

This is the Create a Message Batch call on Claude Platform on AWS.